**Beginner here. Do I have to write the JSON schema by hand for every Python function I want Claude to call?**

Not if you use the tool runner, the beta helper in the Anthropic Python SDK that runs the tool-use loop (`client.beta.messages.tool_runner()`). Import `beta_tool` and decorate a normal function. The decorator makes it a runnable tool and derives the input schema from its signature, so you write no `input_schema` JSON:

```python
import json
from anthropic import beta_tool

@beta_tool
def list_calendar_events(date: str) -> str:
    """List all calendar events on a given date.

    Args:
        date: Date in YYYY-MM-DD format.
    """
    return json.dumps(
        {"events": [{"title": "Existing meeting", "start": "14:00", "end": "15:00"}]}
    )
```

Then pass `list_calendar_events` itself in the runner's `tools` list.